Diego wrote a chat bot that announces whenever a Claude plugin's live release changes. It stayed silent on Thursday even though a new release had gone live.

His bot reads only `claude_plugin_served_version_updated` activities from the Compliance API feed (`GET /v1/compliance/activities`), and that type does not cover every case. The `claude_plugin_version_created` activity, recorded when a plugin gains a version, has an optional field `became_served_version`. When it is true, the new version became the plugin's served version as soon as it was created, and there may be no `claude_plugin_served_version_updated` record for that change. When it is false, the served version stayed as it was, and making this version the served one later is recorded as `claude_plugin_served_version_updated`.

The fix is to request both types:

```
GET /v1/compliance/activities?activity_types[]=claude_plugin_version_created&activity_types[]=claude_plugin_served_version_updated
```

The bot then also announces new versions whose flag is true.